**Nobody on my team remembers who set `max_tokens` in our Claude API client or why. Is it relevant to a cost review?**

It is one of the two things that a cost profile checks in order to size output spend. The other is how long the visible responses are. Find the `max_tokens` value in the request-building code, sample some real replies for length, and record both.

Visible length doesn't always account for all output tokens. If the model's default runs thinking when `thinking` and `effort` are omitted, that thinking is a hidden output-token line item. Defaults vary by Claude model and change across releases, so look yours up in current documentation or the live Models API.